`none` is a storage type in the `inference_data_privacy` object of a Claude API Workspace, represented by the `BetaNoStorage` object. It is valid only for `safeguards_storage`, the field that says where data retained by Anthropic's safeguards systems goes. The value means that the organization's zero data retention applies, even if External Storage is still attached. The beta Create Workspace endpoint returns the enclosing object only when `efs-2026-10-01` is sent in the `anthropic-beta` header.

```json
{ "safeguards_storage": { "type": "none" } }
```